**Building a progress panel for a graded agent run: which events feed it?**

Our dashboard should show the agent's activity and the grading rounds separately. We use outcomes in Claude Managed Agents. What should each panel listen for?

**Answer:** Both come from the session's event stream. In Managed Agents (beta, header `managed-agents-2026-04-01`), an outcome is a target plus a rubric that a grader checks. Feed the activity panel from `agent.*` events, such as messages and tool use, which show work toward the outcome. Feed the grading panel from `span.outcome_evaluation_*` events, which show the number of iteration loops and the grader's feedback process. The second family is emitted only for outcome-oriented sessions, so that panel stays empty for a session with no outcome.